A monitoring visit report, as described in the clinical-trial-protocol skill of Anthropic's `anthropics/life-sciences` repository, is prepared by the monitor after each visit to a study site. The report is submitted to the sponsor. The site receives the findings and responds to any issues raised, and corrective actions are then followed up. The skill places these steps under Section 10.7, Clinical Monitoring, of the protocol.